**The Claude Code plugin in Claude for commerce**

The Claude for commerce blueprint, an open-source reference implementation of a customer-facing shopping agent and a store-facing merchant agent, includes a plugin for Claude Code. The plugin reads the cloned repository (github.com/anthropics/commerce-agents) and uses it as the reference while it builds a commerce agent against your own systems. Installation instructions are in the repository README.

The plugin has two kinds of content: commands and skills.

Four commands span the path from nothing to a tested agent. `/scaffold-commerce-agent` creates the initial agent or agents. `/add-commerce-flow` extends an existing agent by one flow. `/author-commerce-evals` produces the evaluation suite. `/review-commerce-agent` serves a different starting point, an agent that you already run: it maps that agent, sets it against the reference for comparison, and converts only the parts you select.

Six skills accompany the commands, and they load whenever a Claude Code conversation matches their subject. They cover:

- the architecture
- prompt caching
- UI as tools
- trust and safety
- evals
- merchant operations

A developer who asks Claude Code how to present a product comparison as a component in the conversation is on the subject of the UI-as-tools skill, while a question about testing an agent falls under the evals skill. These six plugin skills support the development conversation in Claude Code. They are separate from the five skills that the shopping agent has and the five that the merchant agent has, such as customer care or pricing and promotions.